File size, dimensions and native resolution are three independent limits on every image in a Claude API request. File size is capped at 10 MB (base64-encoded) on the Claude API and on Claude Models on Google Cloud (Google managed), and at 5 MB (base64-encoded) on Amazon Bedrock. Dimensions are capped at 8000x8000 px, with a stricter limit once the request carries more than 20 images. Native resolution belongs to the model: an image above it is normally downscaled before processing.